Platform engineer Sofia is porting a skill download job from AWS to Google Cloud. Her AWS request names the workspace in a header, and she is looking for where that value goes in the new request.

The examples for the Download Skill Version Content endpoint (beta), which returns a skill version as a zip archive, place it differently on the two platforms. Claude Platform on AWS passes the workspace ID as a header:

```bash
-H "anthropic-workspace-id: $ANTHROPIC_AWS_WORKSPACE_ID"
```

Google Cloud (Anthropic managed) writes the project and the workspace ID into the URL path, ahead of `invoke`:

```
https://claude.googleapis.com/v1/projects/$ANTHROPIC_GOOGLE_CLOUD_PROJECT/locations/global/workspaces/$ANTHROPIC_GOOGLE_CLOUD_WORKSPACE_ID/invoke/v1/skills/$SKILL_ID/versions/$VERSION/content
```

Sofia builds the Google Cloud URL from her project and workspace values and leaves the workspace header out, as the Google Cloud example does.